`inputSchema` is the required field of a Model Context Protocol (MCP) `Tool` that defines the parameters the tool expects. In the 2026-07-28 schema its value is a JSON Schema object, and its root must contain `type: "object"`, because tool arguments are always JSON objects. This one expects a single `location` string:

```json
"inputSchema": {
  "type": "object",
  "properties": {
    "location": {
      "type": "string",
      "description": "City name or zip code"
    }
  },
  "required": ["location"]
}
```